**Q: We've been looking at the Claude Cookbooks CI review command for ideas. What does the review it posts actually look like?**

The `review-pr-ci` command in anthropics/claude-cookbooks gives Claude a Markdown template for the review body. It opens with a "PR Review" heading, a Recommendation line, and a Summary of one or two sentences on what the pull request does:

```markdown
## PR Review

**Recommendation**: APPROVE | REQUEST_CHANGES | COMMENT

### Summary
[1-2 sentence overview of what this PR does]
```

Two collapsible `<details>` sections follow. The first has the title "Actionable Feedback (N items)" and lists specific items that need attention, using checkboxes. The second has the title "Detailed Review" and holds the longer analysis. The finished text is posted through the `--body` option of `gh pr review`.